**Comparison: fast mode on Claude Opus 4.6 and on Claude Opus 4.7**

On May 12, 2026, Anthropic extended its fast mode research preview to Claude Opus 4.7 and described the new offering by comparing it with fast mode on Claude Opus 4.6. The changelog entry was marked Beta and concerned API accounts. The table reflects the terms as Anthropic stated them on that date.

| Term | Fast mode on Claude Opus 4.7, relative to Claude Opus 4.6 |
|---|---|
| Pricing | Same |
| Rate limits | Same |
| Access | Same, by waitlist |

On cost, limits and entry, then, the announcement drew no distinction between the two models. A developer deciding whether to run fast mode on Opus 4.7 rather than Opus 4.6 faced equal pricing and equal rate limits, and the waitlist governed access in both cases.

The request is where Claude Opus 4.7 is selected. Anthropic's instructions for the newer model were to set `speed: "fast"` together with `model: "claude-opus-4-7"`, and to send the `fast-mode-2026-02-01` header:

```
speed: "fast"
model: "claude-opus-4-7"
```

Two dates appear in these details, and they differ. The header's name contains `2026-02-01`, while support for Claude Opus 4.7 was announced on May 12, 2026. Requests for fast mode on Opus 4.7 send the header exactly as `fast-mode-2026-02-01`.